**Keeping auto mode's built-in environment entries in Claude Desktop and Agent SDK apps**

Administrators who manage auto mode's environment list can lose all of its built-in entries in Claude Desktop and in Agent SDK apps. Claude Code 2.1.326 extended full replacement to those apps whenever the managed list omits `"$defaults"`. To avoid the loss, an administrator either includes `"$defaults"` or copies the sensitive-target entries into the list. The setting in question is `autoMode.environment`.